A DevOps consultant is writing an onboarding note for a client and wants to name the exact tools that cover building and launching tests when Claude is connected to the client's chaos engineering platform. The Steadybit connector for Claude includes seven tools for experiments and templates:

```
create_experiment
create_experiment_from_template
draft_experiment
get_experiment
run_experiment
get_template
list_templates
```

These line up with what the connector offers: reading existing designs, drafting experiments from a plain-language description, creating them from the client's own templates, and starting runs. In the note he adds a warning from Steadybit's listing: starting an experiment is marked destructive, so Claude asks before it injects a fault.